**Worked example: a study plan drawn from "Claude with Google Cloud's Vertex AI"**

Priya plans to build an assistant that uses Claude through Google Cloud's Vertex AI. She wants it to hold a conversation, search a collection of documents and call a few tools of her own. She maps each need to a module of the Claude Academy course "Claude with Google Cloud's Vertex AI".

Her first stop is Accessing Claude with the API. She needs Vertex AI setup and making a request before anything else, and the same module teaches accessing the API, multi-turn conversations, system prompts and response streaming. Temperature, controlling model output and structured data are there too.

For her tools she reads Tool use with Claude. The lessons on tool functions, tool schemas, handling message blocks and sending tool results come early. Because she has several tools, she adds multi-turn conversations with tools and using multiple tools. She notes that the module also covers the batch tool, tools for structured data, the text edit tool and the web search tool.

Document search sends her to Retrieval Augmented Generation (RAG). She studies text chunking strategies, text embeddings, and the full RAG flow with its implementation lesson. The remaining lessons are BM25 lexical search, a multi-index RAG pipeline, reranking results and contextual retrieval.

Citations interest her as well, and that lesson belongs to a different module, Features of Claude. It appears there with extended thinking, image support and prompt caching, which includes a lesson on the rules of prompt caching.